By October, a school-bus route planner has six overlapping notes files about the same detour, and the developer merges them by hand every Friday. The planner uses `claude-opus-5-6` with the Claude API's memory tool, the feature that saves files under `/memories` between sessions. Its tool description already asks for an organized directory, and when clutter builds up regardless, a note in the developer's prompt can reinforce that:

```text
Note: when editing your memory folder, always try to keep its content up-to-date, coherent and organized. You can rename or delete files that are no longer relevant. Do not create new files unless necessary.
```

The note sets a standard for the content, permits cleaning up stale files and discourages extra ones. The application's handler runs the `rename` and `delete` requests that such cleanup involves.